A developer building a homework tutoring app tried her practice questions on Claude Opus 5.5 in claude.ai before writing any code. Now she wants to know what standing instructions the model was working under in those chats. So far she has been guessing at them from the replies.

She can read the text directly. Anthropic publishes the system prompt, meaning those standing instructions, that Claude Opus 5.5 uses on claude.ai and the Claude apps. It sits in the Claude Platform release notes at https://platform.claude.com/docs/en/release-notes/system-prompts/claude-opus-5-5.

The address ends in the model's Claude API ID, `claude-opus-5-5`, and the page is specific to that model. For advice on writing her own instructions, a separate guide called "Prompting Claude Opus 5.5" covers behavioral differences and prompting patterns specific to the model.